An eval for a Claude-powered podcast summarizer had been running for an hour when the script died near the end. It collected results in memory and saved them in one final write, so every finished case vanished.

The file layout of the `/claude-api hillclimb` workflow, which reruns a fixed eval after each change to an app, is designed around this failure. Each variant directory, such as `baseline/` or `v1/`, contains a `results.jsonl` file with one JSON line per case per rep, where a rep is one repeated run of a case. The runner appends each line as the case completes, so a crash doesn't lose finished work.

With two reps, a single case contributes two lines, abbreviated here:

```json
{"prompt_id": "case_17", "rep": 0, "grade": true}
{"prompt_id": "case_17", "rep": 1, "grade": false}
```

The summarizer's developer moves the write inside the loop, appending a line after each completed case.